**I assume the Claude Academy course for scientists is all theory. Would I come away with anything I can use in my own research?**

You would. Most lessons in "AI Fluency for Scientists (beta)" on Claude Academy are hands-on exercises in Claude, and learners build three things:

- **A workspace** where Claude already knows your research, so you can stop explaining it.
- **An agent** that finds the new papers in your field and reports to you every week.
- **A five-task benchmark** that shows whether a new model is better at your work.

The benchmark addresses a practical gap: new models come out often, and their public scores say little about your own tasks. The course is in beta and is aimed at working life scientists.